**Q:** What's the correct way to switch off dynamic workflows? In most APIs I'd just clear the field.

**A:** Clearing it backfires here. On a Claude Managed Agents (beta) agent, send `workflows: {"type": "disabled"}` in an `agents.update()`. For an agent whose `multiagent` block has the `multiagent_20261001` type, the update contains:

```json
{
  "multiagent": {
    "type": "multiagent_20261001",
    "workflows": {"type": "disabled"}
  }
}
```

The feature stays off until an update turns it on again. Don't send `workflows: null`. A `null` puts a member of the block back to its default, and the default for `workflows` is enabled. Sessions that already exist are unaffected, because a session copies the setting when it is created.